**How do I tag all our gateway telemetry with an environment name like "prod"?**

Set `telemetry.resource_attributes` in `gateway.yaml`, the configuration file for the Claude apps gateway. It attaches fixed labels to the telemetry of sessions signed in through the gateway:

```yaml
telemetry:
  forward_to:
    - url: https://otel-collector.internal.example.com
  resource_attributes:
    service.namespace: claude
    deployment.environment.name: prod
```

Each label is an OpenTelemetry resource attribute. The labels are the same everywhere: if you list several collectors under `forward_to`, every one of them receives the same set. Sessions only pick the labels up when `telemetry.forward_to` and `listen.public_url` are both set too, and every gateway replica needs Claude Code v2.1.281 or later.